**Our contract caps SLA credits at 10% of the monthly fee. My read is that this won't make us whole after an outage. Is that how Claude's contract summary would put it?**

That matches the wording Claude is given. The stakeholder-summary skill in the commercial-legal plugin of Anthropic's claude-for-legal repository translates the finding "SLA credits capped at 10% of monthly fee" for a business reader as: "If the service goes down, we get a small credit back. It won't cover the cost of the downtime to the business." An SLA credit here is money returned when the service is down. The skill's translation tells the stakeholder two things: some credit does come back, and it falls short of what the outage costs the business.